**Checking effective size without setting off another summary**

Suppose an agent on the Claude Messages API has already gone through a round or two of threshold compaction (beta), and its message list holds `compaction` blocks, the summaries that replace older context. The developer wants to know how many tokens the conversation effectively takes now, and does not want the check itself to produce a new summary. Counting tokens meets both needs, since earlier compaction blocks are taken into account and no new compaction is ever triggered. The route for this is `/v1/messages/count_tokens`.